First turn architecture is the name for the opening step of a Claude API exchange that uses thinking and tools together. On the input side there are two components: the tools configuration and the user message. On the output side there are three: thinking, a text response and a tool use request. No tool result exists yet at this stage, since the application supplies it in the following turn.